The `enabled_events` field, set when you create or update an organization webhook endpoint (Claude API beta), names the event types Anthropic delivers to that URL. The groups include encryption key events, for when your key management service (KMS) keeps refusing a customer-managed encryption key or the key works again, and customer-owned storage events, for when a bucket fails Anthropic's daily check or passes it again. User profile events cover a restriction or ban starting or ending, but their delivery isn't live, and Anthropic doesn't send them.